After an overnight scan, a backend developer at a food delivery startup suspects that many entries in the report describe the same few mistakes. Scanners often flag one bug at multiple call sites or report multiple symptoms of a single cause, so Anthropic's guide "Using LLMs to secure source code" says to deduplicate by root cause.

One practical approach it offers has two passes. A cheap deterministic pass comes first, matching findings in the same file and the same category whose vulnerability line numbers fall within ten lines of each other. A model then applies qualitative rules to what remains.

There is another method if the harness, the tooling that runs the agents, generates a proof of concept (PoC) and a patch for each finding: check whether the patch for one finding also disarms the PoCs of others.